**Q: How do I pull the actual text out of a Claude response in PHP when going through Amazon Bedrock? `$message->content` isn't a string.**

It's a list of content blocks, and you want the first one whose `type` is `'text'`. `array_find` picks it out. Here is a full call to Claude Opus 5.5 on Bedrock's `bedrock-mantle` endpoint with the PHP SDK's `MantleClient`:

```php
use Anthropic\Bedrock\MantleClient;

$client = new MantleClient(awsRegion: 'us-east-1');

$message = $client->messages->create(
    model: 'anthropic.claude-opus-5-5',
    maxTokens: 1024,
    messages: [
        ['role' => 'user', 'content' => 'Hello, Claude'],
    ],
);

echo array_find($message->content, fn ($block) => $block->type === 'text')->text;
```

The named arguments are camelCase (`awsRegion`, `maxTokens`). Install the dependencies with `composer require anthropic-ai/sdk aws/aws-sdk-php`.